References recorded by two entities never line up perfectly, and a spreadsheet VLOOKUP drops the pairs that almost match. An intercompany reconciliation prompt for Claude Cowork recovers those near-misses by stating how the matching should be done. With a phrase such as "fuzzy-match by amount and reference", the user asks Cowork for a fuzzy match.